**People keep mentioning an "agentic loop" when they talk about Claude Code. What are the steps, and how does Anthropic's intro webinar get you to a first task?**

The agentic loop has four steps, in this order: read, plan, act, observe. Anthropic's "Claude Code: Foundations" webinar teaches it as part of handing Claude Code a first task. You install the CLI (the command-line interface that runs in your terminal), point it at a real repository, and then run that loop on a live bug. The webinar also includes plan mode in this part, which lets you review the strategy before Claude Code executes it.